In the terminal inside VS Code, Claude Code's text looks scrambled on Wei's laptop: some characters are drawn wrongly and lines are hard to read. He has been closing and reopening the panel, hoping that it clears.

The advice for garbled glyphs is to disable the terminal's GPU acceleration. Claude Code 2.1.161 (June 2, 2026) added a tip for VS Code that suggests exactly this, and it names a second route, the `/terminal-setup` command. An earlier release, 2.1.157 (May 29, 2026), had made `/terminal-setup` disable GPU acceleration in the VS Code integrated terminal to prevent garbled-text rendering.

Wei therefore has two options. He can turn off terminal GPU acceleration himself, or he can let Claude Code do it by running:

```
/terminal-setup
```